A developer who wants Claude usage charged to an AWS bill, and who would rather authenticate with an existing AWS sign-in than obtain an Anthropic API key, can get both at once. Requests go out from the developer's own AWS account, AWS handles who is allowed to make them, and no key from Anthropic is involved. The offering that works this way is Claude in Amazon Bedrock.